While adding an interactive panel to his company's Model Context Protocol (MCP) server, Tomasz found the proposal that introduced the idea, saw it marked "Final", and began copying its wording into his implementation checklist as binding rules.

That document is SEP-1865, created 2025-11-21, which proposed MCP Apps, the extension that lets MCP servers deliver interactive user interfaces to host applications. Its Final status does not make it the live rulebook. SEP-1865 is preserved as a historical record of the design as it was accepted, and changes made to the protocol after finalization are not reflected in it.

Tomasz can read SEP-1865 to understand the accepted design and its motivation. His checklist should come from the current MCP specification and its changelog, which hold the authoritative requirements.